`mcpFileMentionsEnabled` ("Let members add files with @") is a boolean key of Claude Desktop on 3P (third-party deployments), available since 20.12914.0 and off unless set to `true`. It lets members type @ in a chat to find and reference a file. The list comes from the member's own Google Drive and Box, where `managedMcpServers` has them at Google's or Box's address. Google Drive also counts behind the organization's gateway or on a server of that name. What members type after @ goes there before they send.